**Template, Workspace and Loop in Claude Managed Agents**

An agent that edits files needs something to decide what to do next and somewhere to do it. Claude Managed Agents keeps these two jobs in separate places.

The deciding happens in the agent loop, which is Claude together with the tool calls it makes. This loop runs on Anthropic's orchestration layer. Its input is the Agent config, the persisted object that holds the model, system prompt, tools, MCP servers and skills.

The doing happens in the container, an isolated compute instance. When the loop issues a tool call for a bash command, a file operation or a piece of code, the container is where that call executes. The loop itself never moves into the container. It acts on the container from outside, through tool calls.

A container is provisioned from an Environment, a template that defines the configuration for container provisioning. The API surface reflects this relationship:

| Concept | Endpoint |
|---|---|
| Agent | `/v1/agents` |
| Session | `/v1/sessions` |
| Environment | `/v1/environments` |
| Container | none |

A developer therefore addresses three of the four core concepts through the API. Container configuration is expressed through the environment template, because no container endpoint exists to call.

The session is the stateful interaction with the agent, and it carries resources. These come in three kinds: files, repos and memory stores. They are attached at session startup, so a developer who wants the agent to work on a particular repository lists it among the session's resources when the session starts.